A plugin can disappear from a Claude Enterprise organization with no Compliance API Activity Feed event naming it. Git synchronization, deletion of a member's account and deletion of the organization all remove plugins this way, and deleting a marketplace logs just one `marketplace_deleted` event. An inventory stays accurate only if the whole plugin list is fetched again from time to time and missing entries are noted, since absence from the list is how a deletion shows in the Plugins API.